A board-game café is building a rules helper for its table tablets, using Claude in Microsoft Foundry. The owner created a Claude Sonnet 5.6 deployment in the Foundry portal and called it `rules-helper`. A freelancer then wrote the Python code with `claude-sonnet-5-6` as the model and got `Deployment not found`.

On Foundry, the `model` parameter (`Model` in the C# and Go SDKs) must hold the deployment name. That name equals the model ID by default, for example `claude-opus-5-6`, but a custom name takes its place in requests. This value is worth confirming whenever `Model not found`, `Deployment not found`, or `Invalid model parameter` appears.

```python
from anthropic import AnthropicFoundry
from azure.identity import DefaultAzureCredential, get_bearer_token_provider

token_provider = get_bearer_token_provider(
    DefaultAzureCredential(), "https://ai.azure.com/.default"
)
client = AnthropicFoundry(
    resource="example-resource",  # your resource name
    azure_ad_token_provider=token_provider,
)

message = client.messages.create(
    model="rules-helper",  # deployment name
    max_tokens=1024,
    messages=[{"role": "user", "content": "How does castling work in chess?"}],
)
print(message.content)
```